**Q: Claude across Excel and PowerPoint is Windows-only, right?**

It isn't. Anthropic's "Cowork and plugins for finance" announcement made Claude working across Excel and PowerPoint available on both Mac and Windows. The release was a research preview, and it was open to all paid plans. The feature lets Claude carry context between the two apps, so that a multi-step finance task such as updating a model and then building a deck runs end to end. To get started, users download two add-ins: the one for Claude in Excel and the one for Claude in PowerPoint.